Three mistakes lead to the same Claude API message, `'{entry}' is not a valid fallback target for '{model}'`, a 400 error from the server-side fallback beta. The caller may lack access to the named model, the entry may repeat the model that the request already uses, or the model may not be among those allowed to take over for it. To pick an acceptable replacement for the `fallbacks` entry, call `GET /v1/models/{model}` for the requested model and read `allowed_fallback_models`.